# GleanMark Plugin Tools Compared by Type

The GleanMark plugin for Claude exposes trademark research as named tools. The groups below sort a selection of them by what their names indicate. TTAB, which appears in several names, is the Trademark Trial and Appeal Board.

| Group | Tools |
|---|---|
| Analysis | `analyze_portfolio_risk`, `analyze_prosecution_history`, `analyze_ttab_proceeding` |
| Availability | `check_brand_availability`, `check_domain_availability` |
| Comparison | `compare_marks` |
| Counting | `count_filings_by_period`, `count_trademarks_by_attributes` |
| Evidence | `get_coexistence_evidence`, `get_crowded_field_evidence`, `get_disclaimer_evidence` |
| Mark and class lookups | `get_chain_of_title`, `get_cited_mark_history`, `get_class_relationships`, `get_fame_profile` |
| Correspondent lookups | `get_correspondent_marks`, `get_correspondent_specialization` |
| Client lookups | `get_client_portfolios`, `get_client_ttab_activity` |

A second comparison cuts across these groups and separates tools that save something from tools that only read. GleanMark's listing identifies exactly four research tools that write their analysis to the user's GleanMark account so that it can be opened again. They are prosecution history analysis, TTAB proceeding analysis, Office Action research and TTAB pleading research.

Every tool outside those four only reads. The `analyze_` prefix is therefore not a reliable sign of saving: portfolio risk analysis is absent from the list of four, while prosecution history and TTAB proceeding analysis are on it. The counting, evidence, availability and comparison tools in the table are likewise outside the four.

One limit applies to the whole set. The plugin never files, edits, deletes or pays for anything.